Spending enrichment credits is the owner's decision in Anthropic's Small Business plugin. Leads with no company on file can get a company-fit score through Apollo or Clay when one is connected, but that lookup is metered, so `lead-triage` raises the credit cost once and Claude relays the question unanswered. Should the owner say no, or the lead-data connector be unreachable, those leads keep a flat company fit, and the list must disclose this instead of claiming to be ranked by fit. The `call-list` skill sets these rules.